**My Managed Agents session sometimes stops at a tool call and just waits. I thought only `always_ask` tools did that, and this one is on `auto`. Bug?**

That is expected. In Claude Managed Agents, a tool call pauses for the client's decision in two cases: its permission is `always_ask`, or its permission is `auto` and no determination was reached. An `auto` tool can therefore pause too.

Your client answers by sending the session a user tool confirmation event, which names the paused call and either allows or denies it. In the Anthropic Java SDK that event is `BetaManagedAgentsUserToolConfirmationEventParams`, sent through `client.beta().sessions().events().send(...)` with the call's ID and a result of `ALLOW` or `DENY`. To spot such calls in the stream, look for an evaluated permission of `BetaManagedAgentsAgentEvaluatedPermission.ASK` on the tool-use event.